Accepting the Enterprise Frontier Safeguards (EFS) terms on Claude Platform grants access to the EFS beta only to organizations that don't process protected health information (PHI). Holding a Business Associate Agreement (BAA) with Anthropic leaves this rule as it is. For a company with a BAA, EFS is also not currently available on Claude Models on Google Cloud (Google managed) or on Amazon Bedrock.